**Q: Once my client has the protected resource metadata from the MCP server, what did SEP-985 have it do with that document?**

Use it to reach the authorization server. In the flow laid out by Model Context Protocol (MCP) proposal SEP-985 (2025-07-16), the MCP server acts as the resource server, and the metadata it returns contains the authorization server URL. The client validates that metadata first, then builds the authorization server metadata URL and sends this request to the authorization server, not to the MCP server:

```
GET /.well-known/oauth-authorization-server
```

The response is the authorization server metadata. Since SEP-985 has Final status and doesn't reflect later protocol changes, take present-day requirements from the current MCP specification and changelog.